Once the pods of an old beta MCP tunnel install in Claude Enterprise have disappeared from Kubernetes, one removal step remains, and the deployment tool decides which. An install applied with `kubectl apply` needs the resources in its manifests deleted from the cluster. An install managed by Argo CD needs its Application deleted. Neither of those runs a Helm uninstall. Only an install managed by Helm itself ends with the following command, joined to the pod wait by `&&` and shown here with the default name:

```bash
helm uninstall mcp-tunnel -n mcp-tunnel
```